A hillclimb eval report on Claude Platform needs three kinds of information in its v2 `state.json`: the grading criteria, the variants and the eval rows. The criteria on which each example is graded go in an array of type `Metric[]` named `metrics`. The variants, led by the baseline, go in a `Variant[]` array named `variants`. All rows of the eval set, with none left out, go in an `Example[]` array named `examples`. These three are the top-level fields that carry the required mark.